**Just authorized Slack on claude.ai. Can I get my already-running Claude Code session to pick it up from my phone, and how do I know it worked?**

Yes, if that session runs in an interactive terminal, since that's the condition for the `reconnect` subcommand to work from mobile and web over Remote Control. Send the command with the connector's name and leave out the quotes:

```text
/mcp reconnect claude.ai Slack
```

From the Claude mobile app or claude.ai/code, success looks like this reply: `Reconnected "claude.ai Slack".` You can also run the same command at the Claude Code prompt on the computer, where Claude Code says it reconnected to `claude.ai Slack`.